The DNS TXT record that publishing can ask for shows Anthropic that you control the domain of your Sign in with Claude OAuth app (beta). DNS changes can need as long as 48 hours to take effect, so request the record well ahead of the date the app must be live. You don't have to wait for the submission dialog box: the checklist on the app's page in the Claude Console has a **Prove your domain** step that sets the homepage and gives you the record early.